# How to list an organization's Claude directory activities

The Compliance API records five activity types for Claude directory cases and domain names. Request them with the `activity_types[]` filter, which cannot be combined with `exclude_activity_types[]`.

```http
GET /v1/compliance/activities?activity_types[]=claude_directory_case_created&activity_types[]=claude_directory_case_replied&activity_types[]=claude_directory_domain_added&activity_types[]=claude_directory_domain_checked&activity_types[]=claude_directory_domain_removed
```

Keep paging until `has_more` is `false`, then sort the results as follows.

1. **Group case activities by `case_id`**, which looks like "dcas_01HX...". `claude_directory_case_created` means a member of the organization opened a case, for example a request for Verified status or an appeal of a directory decision. `claude_directory_case_replied` means a member replied to one of the organization's open cases.
2. **Read `case_type` to see what the case asks for.** A created case lists `appeal`, `oauth_app_review`, `unspecified`, `upload_hosts_request` or `verified_request`. A reply lists the same values except `oauth_app_review`.
3. **Group domain activities by `domain`**, such as "example.com". `claude_directory_domain_added` marks a name the organization intends to prove it controls. All three domain types refer to names kept separate from the organization's email domains.
4. **Read the checks.** `claude_directory_domain_checked` records a test of whether the organization controls a name it added. It reports a `result` and a `method`, which is either `dns_txt`, a search for a DNS TXT record for the name, or `unspecified`.
5. **Look at what follows a removal.** `claude_directory_domain_removed` records that an added name was removed. The same record appears when the organization re-adds a name that was not proved in the time allowed, and then a `claude_directory_domain_added` record for that name comes just after it.